A price-comparison site for camping gear lets its agent's commands browse the open web. A new engineer sees a list of cluster addresses in the network settings, takes it for an allowlist and nearly adds the agent server to it.

In self-hosted Claude Managed Agents with `egress.mode: publicInternet`, that list does the opposite. `egress.clusterCIDRs` in `cma-values.yaml` names addresses to block, such as the cluster's API endpoint. The path to your servers is opened by `egress.cmaServer`:

```yaml
egress:
  mode: publicInternet
  clusterCIDRs:
    - 203.0.113.10/32   # the cluster's API endpoint
  cmaServer:
    pods:
      namespace: cma-server
      matchLabels:
        anthropic.com/role: server
    port: 8400
```

The `cma-sandboxes` chart already blocks `10.0.0.0/8`, `172.16.0.0/12`, `192.168.0.0/16` and `100.64.0.0/10`. A pod, service or node range outside those four has to be listed under `clusterCIDRs` too. In this mode, sandbox code can send any data it can read to the public internet.